Priya, a product manager, collects feedback on a release plan by screenshotting a page, pasting it into chat and copying replies back by hand. The page is a Claude Code artifact, a live web page that Claude Code publishes from a session to claude.ai, so her colleagues can comment on it directly. She opens the artifact in her browser, uses the **Share** control in the page header to open the share dialog, and gives each person in her organization the **Commenter** role. Sharing within an organization is available on Team and Enterprise plans. Once comments arrive, she can have Claude read them and reply to them, which requires Claude Code v2.1.221 or later. Claude can reply only in threads that she has activated by sending it a comment there.